SEP-1330, titled "Elicitation Enum Schema Improvements and Standards Compliance", is a Final, Standards Track proposal for the Model Context Protocol (MCP), created 2025-08-11. It introduced multi-select enum schemas for elicitation, the feature through which a client shows the user a choice and returns the answer to the server. Elicitation does not support arbitrary JSON types like arrays and objects, which keeps choices easy for clients to display, but the proposal argued that multiple-selection enumerations are easy to implement anyway. The SEP is preserved as a historical record, and the current MCP specification is authoritative.